Only seven models, none from the Fable or Mythos families, appear on the narrowest platform list for keep-tail compaction, the beta (`compact-2026-09-04`) that condenses early turns while leaving the latest ones verbatim. They are Claude Haiku 5.5, Claude Sonnet 5, Sonnet 5.5, Sonnet 5.6, Claude Opus 4.8, Opus 5 and Opus 5.5. This set applies to Microsoft Foundry (hosted on Azure), whose list differs from that of Microsoft Foundry (hosted on Anthropic).